# Questions and answers: competitive intelligence and drug repurposing with ChEMBL in Claude

**Can Claude survey the drugs in a therapeutic area?**
With the ChEMBL connector, which links Claude to EMBL-EBI's ChEMBL database, it can. Analyzing therapeutic landscapes and spotting repositioning opportunities is one of the connector's use cases. A typical request reads:

```
What are all the approved drugs for treating hypertension? Show their mechanisms of action
```

**Which tool finds drugs by disease?**
That is `drug_search`. It locates approved drugs and clinical candidates by therapeutic indication, using MeSH disease terminology. Results show development phase, approval dates, and safety warnings.

**Where does mechanism information come from?**
The `get_mechanism` tool accesses manually curated mechanism of action data for approved drugs. An entry describes how a compound interacts with its biological target, for example "Cyclooxygenase inhibitor", and comes with an action type (INHIBITOR, AGONIST, ANTAGONIST) and supporting references.

**Can I start from one drug and find others that share its target?**
Yes, with a prompt like this one:

```
Find the mechanism of action for pembrolizumab and identify all other compounds targeting the same protein
```

**Who does this kind of work with the connector?**
Pharmaceutical project teams use it for competitive intelligence on drug pipelines, for assessing target tractability, and for evaluating ADMET liabilities early. Academic researchers investigate drug repurposing, and pharmacologists research mechanisms of action, polypharmacology risks, and off-target effects. The connector is also meant for medicinal chemists, drug discovery scientists, and computational biologists and cheminformaticians.